**The `uv run` entry for a Python MCP server in a directory plugin**

This `.mcp.json` entry starts a Python MCP server whose packages are pinned by a committed `uv.lock`, in the form the Claude plugin directory expects. Running PyPI packages in a plugin is open to organizations with Verified status. Change the server name and script to your own, and leave the options in the order shown. `${CLAUDE_PLUGIN_ROOT}` is the variable Claude Code sets to the plugin's installation directory.

```json
{
  "mcpServers": {
    "my-server": {
      "command": "uv",
      "args": [
        "run",
        "--directory", "${CLAUDE_PLUGIN_ROOT}",
        "--project", "${CLAUDE_PLUGIN_ROOT}",
        "--frozen", "--isolated", "--no-dev", "--no-build", "--no-config", "--no-python-downloads",
        "${CLAUDE_PLUGIN_ROOT}/server.py"
      ]
    }
  }
}
```